**We set up an MCP tunnel in claude.ai a while back. How can I tell whether it's one of the early preview ones, and does that matter before I change its config?**

It matters, and the tunnel's page in claude.ai tells you. Any one of these signs marks a research preview tunnel:

- The page shows a **Beta** badge.
- The page shows **Beta token**.
- The page has no **Connect tokens** section.

If one of them fits, read the guidance on upgrading from research preview first. That guidance comes before the regular Claude Enterprise procedure for applying a change, which deploys edited values or config files to a running tunnel stack.